**Q: After a Claude Desktop update our telemetry dashboard filtered on `claude-code-desktop` went empty. Did Code sessions stop reporting?**

Look at the service name first. In Claude Desktop v6.28899.2 (2026-11-19), a `service.name` set in the managed key `otlpResourceAttributes` began naming Code sessions in place of `claude-code-desktop`. If your configuration sets `service.name` there, Code sessions carry your value, and dashboards that filter on the old name stop matching. Change the filter to the name you configured.

Cowork and Chat were not renamed by this change. Both keep `cowork`, so filters on that name continue to match.